**Q: Our company is on Claude Team and I keep hearing about a "new version of projects." What does it actually do?**

The new version of Claude projects, in public beta on Team and Enterprise plans, lets you hand off multi-part work from a single conversation. You describe what needs to be done, and Claude breaks it up by starting a thread for each piece. Those threads run in parallel, so the pieces don't wait in line behind one another. Claude then reports back on whatever needs your attention. Some organizations can't use it, including those with HIPAA enabled, zero data retention, customer-managed encryption keys, certain custom data retention settings, or access through a third-party provider such as Amazon Bedrock.